One deployment, one MCP server, one tenant: that is the most a Keycloak realm may cover when it accepts workload authorization grants from self-hosted Claude Managed Agents. On the deployment side, the operator lists that server's URL in full as the realm's only entry and makes sure no other server lives beneath its path. These limits prevent a specific failure, in which a token obtained by one MCP server is accepted by a different one. That failure is possible in a shared realm.